**Does Anthropic's healthcare plugin have anything for people building FHIR APIs? I mostly need to understand sending several operations in one request.**

Yes. Claude for Healthcare, the plugin in the GitHub repository anthropics/healthcare, includes a skill called `fhir-developer` that covers FHIR API development: R4 resources, SMART authorization and endpoint patterns. The topic you want is in its reference file `references/bundles.md`, which explains FHIR Bundle operations, meaning requests that carry several entries at once. That file contrasts batch bundles with transaction bundles and gives request and response examples for each. The plugin is marked experimental, is provided as-is for evaluation against test or sandbox systems, and is not validated for clinical use. It installs with these commands:

```
/plugin marketplace add anthropics/healthcare
/plugin install healthcare@healthcare
```